**The claude-api skill's eval report seems to have two kinds of diff. Are both generated from one file?**

No, each has its own input, and both inputs belong in non-baseline variant directories such as `v1/`.

The diff view inside the Harness Changes panel needs `change.patch`. That file is a unified diff of the harness files you edited, cut against your real source paths. Leave it out and the panel has no diff view.

The cumulative vs-baseline diff needs snapshot pairs: for each edited file, a `<name>.before.<ext>` and a `<name>.<ext>` placed in the variant directory. Leave those out and there is no cumulative diff.

To get both views, supply both inputs. The report builder does not raise an error when either is missing, so confirm it by opening the report.